**Comparison: the skill and the hooks inside Sosa Governor**

Sosa Governor, a Claude marketplace plugin that provides SOSA (Supervised, Orchestrated, Secured, Agents) governance for Claude Code, lists four included components: one skill and three hooks. The two kinds differ in what sets them going. The skill responds to what the user says, while each hook runs at a fixed moment in a session.

| Component | Kind | When it applies |
|---|---|---|
| sosa-governor | Skill | On demand, when the user says a matching phrase |
| PreToolUse | Hook | Before a tool call |
| PostToolUse | Hook | After a tool call |
| SessionStart | Hook | When a session starts |

The sosa-governor skill exists for on-demand governance audits, compliance checks and reporting. Its description says to use it when the user says things like "SOSA report", "show trust scores", "check compliance" or "run SOSA audit". Someone working in Claude Code who wants a report can therefore say "SOSA report", and someone who wants an audit can say "run SOSA audit".

The hooks are described by timing instead of by phrases. The start of a session is the moment for SessionStart. A tool call is bracketed by the other two, with PreToolUse running ahead of the call and PostToolUse running once the call has been made.